Developers who want to know how the Zoom Meeting SDK for Windows renders video into an app-owned meeting window can find the explanation in the partner-built Zoom plugin for Claude, in the anthropics/knowledge-work-plugins repository on GitHub. The expected reading beforehand is the SDK Architecture Pattern page, named as the prerequisite. The explanation itself is the Concepts page titled "Custom UI Architecture — How It Actually Works", stored at `partner-built/zoom-plugin/skills/meeting-sdk/windows/concepts/custom-ui-architecture.md`.